**I'm writing a validation check for our Managed Agents configs. Which network flags cause hard API errors if someone leaves them at their defaults?**

Check two of them. In a Claude Managed Agents cloud environment (beta) with `limited` networking, `allow_mcp_servers` and `allow_package_managers` both default to `false`, and each can produce a 400 error.

With `allow_mcp_servers` off, creating a session fails when the agent declares an MCP server whose host is missing from `allowed_hosts`, the sandbox's host allowlist. Agents that it can delegate to count as well, so inspect their servers too.

With `allow_package_managers` off, the API rejects an environment that specifies `packages` (the preinstalled dependencies). Listing the registry hosts in `allowed_hosts` does not avoid that rejection, so your check should require the flag to be `true` whenever `packages` appears.